**`stop_hook_active` in Claude Code Stop hooks**

`stop_hook_active` is an input field that Claude Code sends to `Stop` hooks, the hooks that run when the main agent finishes responding. Its value is `true` when Claude Code is already continuing as a result of a stop hook. A hook should check this value, or process the transcript, so that it avoids blocking on a condition that will never resolve. This script lets Claude stop when the field is `true`:

```bash
#!/bin/bash
INPUT=$(cat)
if [[ "$(echo "$INPUT" | jq -r '.stop_hook_active')" == "true" ]]; then
  exit 0
fi
echo "Run the tests before you stop." >&2
exit 2
```